**Runbook: keeping the host inventory current as you add features to self-hosted Claude Managed Agents**

One way to verify the traffic of a self-hosted Claude Managed Agents server is to record the hosts that your deployment uses for each destination the server can call, then search the egress proxy or firewall log for any other host. The check depends on a current record, so update it whenever you make one of these changes.

**Allowing an MCP server or a Git host.** The server connects to the MCP servers that you allow and to the Git hosts that you allow for the repositories that sessions use. Add each host to the inventory.

**Using `mcp_oauth` vault credentials.** The server contacts the token endpoints that refresh these credentials only if their hosts appear in `mcp.allowed_hostnames`. Record those hosts.

**Setting up workload authorization grants.** Two kinds of host are involved. The first is each OAuth authorization server that you list for the grants. The second is each token endpoint that those servers name, which the server reaches only on hosts in `mcp.allowed_hostnames`.

**Turning on web search or web fetch.** Add nothing. Both tools are off until you turn on the web tools in the server's settings, and where the inference provider (the service that answers model calls) offers them, the provider runs them. The server makes no connection of its own for a search or a fetch.

**Starting the egress gateway.** Track it in a separate record. If you run the gateway, it connects to the hosts that you list for it and sends them the credential values that you store for them. Those connections come from the gateway, so they don't belong in the server's inventory.